An admin at a pharmacy delivery startup has finished the Console part: a federation rule with `oauth_scope: org:admin` now targets an admin service account. The build engineer's remaining job is to make a scheduled pipeline list organization members without storing any long-lived secret or writing token-refresh code.

Claude Platform's SDKs and the `ant` CLI handle this from environment variables alone:

```bash
export ANTHROPIC_FEDERATION_RULE_ID=fdrl_...       # the org:admin rule
export ANTHROPIC_ORGANIZATION_ID=<org-uuid>
export ANTHROPIC_SERVICE_ACCOUNT_ID=svac_...       # optional: the rule's target
export ANTHROPIC_IDENTITY_TOKEN_FILE=/path/to/jwt  # or ANTHROPIC_IDENTITY_TOKEN
ant beta:organization:users list
```

In SDK code, construct the client with no arguments and call the Admin API under `client.beta.organization` (SDK releases from August 26, 2026 on). The exchange of the JWT for an access token happens automatically, and the token is refreshed before it expires. The service account ID is optional.